The office manager of a plumbing company knows her crew sent well over a hundred invoices last month. She worries that an automated read of Zoho Books could pick up only the first handful and understate the month.

The risk is real if defaults are left alone. According to the Zoho Books reference in the month-end-prep skill, part of Anthropic's small-business plugin, the connector's `per_page` parameter, which sets how many records come back in one page, defaults to 10. On invoices it goes up to 200.

Claude is therefore told to set `per_page` explicitly when calling `list_invoices`, and to page on `has_more_page`. It keeps requesting pages until `page_context.has_more_page` is false, because, in the reference's words, "a single page is not the month."